**What Anthropic receives when all Claude Desktop on 3P sessions run on a server**

Counts of app starts and failures can still reach Anthropic, as totals, when Claude Desktop on third-party (3P) is deployed with all sessions on a server and none on the device. This happens only where the server both sends Anthropic a usage report and accepts counts from the app. Product analytics and crash, error, and performance reports are not sent to Anthropic by the app in this arrangement. The two keys that govern them elsewhere, `disableEssentialTelemetry` and `disableNonessentialTelemetry`, have no effect here.